**Which credential gets picked when several are lying around?**

*My laptop has env vars and a saved profile, and sometimes I pass a key in code too. With the Claude API's Python SDK v2 or TypeScript SDK v1, what wins?*

A credential passed in code wins outright, and the client doesn't search the environment or disk for another. If you pass none, both SDKs use the first of these that is set:

1. `ANTHROPIC_API_KEY`
2. `ANTHROPIC_AUTH_TOKEN`
3. The profile named in `ANTHROPIC_PROFILE`
4. The workload identity federation variables
5. The active profile on disk, meaning the one named by the `active_config` file, or `default` otherwise

Having both `ANTHROPIC_API_KEY` and `ANTHROPIC_AUTH_TOKEN` set means the key is used, and the client logs a warning once. These SDK versions target API version `2026-10-21`.